**How to connect Copilot Money to Claude**

Copilot Money is an app for tracking personal spending, budgets, investments, and net worth in one place. These steps cover adding its connector, the link that lets Claude read a user's Copilot Money data.

1. **Check the cost.** No additional payment is needed, because a Copilot Money subscription already includes the connector.

2. **Review the privacy policy first.** Before connecting, Copilot Money recommends reading the AI tool's privacy policy so that you understand how your data may be used.

3. **Find the listing.** The Claude marketplace page is claude.com/marketplace/plugins/copilot-money, headed "Your money, organized." Use the "Add to Claude" link there.

4. **Sign in.** Authentication runs through OAuth. Copilot Money describes OAuth as the same secure login standard that its data aggregators use, and says that as a result your Copilot credentials are never shared with the AI tool.

5. **Start asking questions.** After the connection is made, answers come from your own Copilot Money data. You might ask how much you spent on dining last month, how you are tracking against your budget, how your net worth is trending, or which subscriptions renewed this week.

Each of those questions is phrased in ordinary language, and the response draws on the records in your Copilot Money account.